**Ask first, export second**

When the test cases for a Claude app's eval are going to be real user requests, one conversation precedes the export. It covers retention of the data and personally identifiable information (PII), and it cannot be skipped. The wrong sequence is to pull the requests, save them as an input file, commit it, and only then bring the questions up. Among the ways that eval building goes wrong, that lapse is listed as "ignoring data handling."